`bigid-create-jira-tickets-for-policy-violations` is a skill included in the BigID plugin for Claude. For a given policy, it takes BigID Security Posture risk cases and turns them into Jira tickets, creating one ticket per data source. The plugin's marketplace listing says to use it whenever a user wants to "ticket," "file," or "track" BigID findings.